**Wait call: what the response contains**

A wait call is Claude's use of the wait tool for async tools on the Claude API (supporting models only). It arrives with a `stop_reason` of `tool_use` and a block such as:

```json
{ "type": "tool_use", "id": "toolu_02", "name": "wait", "input": { "timeout_seconds": 120 } }
```

Claude may set `timeout_seconds` to limit this single wait, or omit it. The API takes no action on the value. Text that Claude writes ahead of the call doesn't always reach your application as a `text` block.